**We run services in Java, C# and PHP against the Claude API. Can our shared logging wrapper assume one error class and a request ID for failed federated token exchanges?**

It can't assume either. The Anthropic SDKs report a failed Workload Identity Federation exchange (swapping an identity provider's JWT for an Anthropic token) as `WorkloadIdentityError`, but several languages use another name:

| SDK | Type |
| --- | --- |
| Java | `UnexpectedStatusCodeException` |
| C# | `WorkloadIdentityException` |
| PHP | `OAuthException` |
| Ruby | `Anthropic::Credentials::WorkloadIdentityError` |
| Go | `error` |

All of them give you the HTTP status and the error details from the response body. The request ID is the exception: C# and PHP don't give it. The other SDKs do, either on the error, in the exception's response headers, or in the error's message, so make that log field optional.